# Design note: retrieval as a LangChain tool for Claude

The Claude Cookbook tutorial "Claude RAG agents with LangChain v1" (March 14, 2024; Python, langchain 0.1.11, pinecone-client 3.1.0) gives its Claude agent access to a Pinecone index of arXiv paper chunks through one tool, meaning a function the agent can execute. In the code, `embed` is a LangChain `VoyageEmbeddings` object using `voyage-2`, and `index` is the populated index.

```python
from langchain.agents import tool

@tool
def arxiv_search(query: str) -> str:
    """Use this tool when answering questions about AI, machine learning, data
    science, or other technical questions that may be answered using arXiv
    papers.
    """
    xq = embed.embed_query(query)
    out = index.query(vector=xq, top_k=5, include_metadata=True)
    results_str = "\n\n".join([x["metadata"]["text"] for x in out["matches"]])
    return results_str

tools = [arxiv_search]
```

**Interface.** A string goes in and a string comes out. The `@tool` decorator makes the function a LangChain tool, the `tools` list collects it for the agent, and the docstring states the kinds of question it is meant for.

**Embedding method.** The tool calls `embed_query`, which handles a single search query at retrieval time. The sibling method `embed_documents(texts)` belongs to the indexing stage, where it embeds a list of chunks.

**Search and output.** The query vector goes to Pinecone with `top_k=5`, and `include_metadata=True` brings back the stored metadata. The `text` value of each match is concatenated into one string, separated by two newline characters.

**Testing.** No agent is needed to try it. Calling `arxiv_search.run(tool_input={"query": "can you tell me about llama 2?"})` executes the tool as the agent would. In the tutorial that call printed unprocessed passages about Llama 2 and Code Llama.